**Four mistaken assumptions about starting with Claude Managed Agents (beta)**

*"The agent definition describes the sandbox."* In Claude Managed Agents the agent is the model, system prompt, tools, MCP servers and skills. The sandbox is shaped by the environment. A session references both, as this Python SDK call shows:

```python
session = client.beta.sessions.create(
    agent=agent.id,
    environment_id=environment.id,
    title="Quickstart session",
)
```

When the application sends a user event to this session, the platform provisions the sandbox, and the configuration behind `environment_id` governs how it gets built.

*"The chat quickstarts are fragments."* The three app quickstarts under `managed-agents/` in the `anthropics/claude-quickstarts` GitHub repository are whole, runnable applications. They combine Managed Agents with Vercel's Chat SDK, assistant-ui and CopilotKit AG-UI, one chat framework each.

*"Moving a browser chat to Discord means a new handler."* In the quickstart at `managed-agents/chat-sdk`, the handler is reused. Replacing the Vercel Chat SDK adapter carries it from the browser to Slack, Teams, Discord or WhatsApp.

*"Every Managed Agents quickstart is a chat front end."* The repository also has `managed-agents/knowledge-wiki`, which addresses repeated questions over a body of documents. It distills the corpus into a knowledge wiki a single time, and later questions are answered from the wiki at a fraction of the cost.

Managed Agents is in beta on the Claude API, Amazon Bedrock, Claude Platform on AWS and Claude Models on Google Cloud (Anthropic managed). The example above uses the Claude API.